`Local sessions are not available.` is the message in the 404 that all three Compliance API local session endpoints (list, retrieve, messages) return when the Claude Enterprise parent organization does not have local sessions available. A 503 means something passing: session listings or captured content are temporarily unavailable. Separately, a session absent from results right after it begins may still be captured, since new sessions and messages surface after a short processing delay, typically within minutes.